## Briefing for Teams Taking Over a Zoom Rivet App

These notes draw on the rivet-sdk skill in the partner-built Zoom plugin for Claude, found in the `anthropics/knowledge-work-plugins` repository.

**What Rivet handles.** Zoom Rivet folds three concerns into one module client: auth/token orchestration, a webhook receiver with event dispatch, and typed REST API endpoint wrappers. An app may use several module clients, such as `ChatbotClient` and `VideoSdkClient`.

**How the running code is split.** API calls go through `client.endpoints.*`. Actions triggered by events run in callback handlers, the functions registered to respond to those events.

**Which auth to expect.** Auth models vary by module. A Chatbot module uses Client Credentials. Team Chat, Meetings, Phone, Accounts and Users modules use either User OAuth or S2S (server-to-server) OAuth. The Video SDK module uses JWT (JSON Web Token) auth for the Video SDK API.

**Restarts.** The skill advises persisting OAuth tokens and state so that restarts are stable.

**Upgrades.** For moving between versions, the skill recommends a workflow based on the changelog plus TypeDoc.

**A hazard to check.** In Rivet's sample patterns, each module runs its own receiver port, the port on which it accepts webhooks. If several modules end up on one port by mistake, the skill warns, webhook routing and verification behavior can break in non-obvious ways.